A technical lead planning both a storefront helper and a back-office helper for sellers needs to sort prompt material into what stays fixed and what changes each turn.

Anthropic's commerce-agents repository makes the split in each role's `prompt.py`. `build_static_system(config, skills)` renders identity, the most-turns rules, the fence notice and the skill index from the config and installed skills. Its output is the same bytes for the life of a deployment, which lets it be read from cache.

`build_dynamic_context(...)`, in the same module, renders per-request material inside the role's data fence. For the shopping agent that is preferences, memory facts, the cart, the page, the account block and the time. For the merchant agent it is the store context, memory facts and the time. Context blocks from the backend have their own size cap.